A regression guard for preserved thinking on the Claude API is a continuous integration (CI) job. It takes one captured multi-turn conversation for each traffic class (each distinct kind of traffic the product serves) and replays it with `prefix_mismatch_behavior: "error"`. On models with preserved thinking, such as Claude Fable 5.2 and Claude Haiku 5.5, a thinking block's signature records the system prompt, tools and messages that preceded it. With `"error"` set, a request that altered any of those fails. A commit that starts editing already-sent content therefore fails the build before it ships.